**Q: Our agent's memory store is getting cluttered. I've heard Dreams in Claude Managed Agents can tidy it up without touching the original. Is that accurate?**

Yes, by default the input store is never modified. A memory store is a collection of text documents that survives across sessions. Dreams is an async job that reads one memory store plus 1–100 past session transcripts and produces a new, reorganized output memory store. It deduplicates, replaces stale entries and surfaces insights, and you can review the output or discard it.

Dreams help keep memory stores under their cap of 10,000 memories. As of September 2026 the feature is a research preview, which needs both access and the `dreaming-2026-04-21` header.